**Q: I've run plenty of deals on both sides. I'm assuming the DealCentre AI connector shows view and download activity on my buyer-side deals and handles diligence questions on my advisor-side ones. Correct?**

That has the two sides reversed. The Claude marketplace listing for the Intralinks DealCentre AI MCP (Model Context Protocol) server ties each of these transaction-management features to a side of the deal. Reviewing document activity by buyers and third parties, meaning views and downloads, is supported on advisor-side deals. Submitting or proposing due diligence questions is supported on buyer-side deals. An advisor would therefore use Claude to review how buyers and third parties have viewed or downloaded documents, while a buyer would use it to submit or propose questions.